A parcel-locker network lets its dispatch agent reassign lockers through an internal service, which wants signed proof of which agent is calling. While the agent ran on hosted Claude Managed Agents, that proof was a workload authorization grant signed by Anthropic. The team is now planning a move to its own server and has written "keep the Anthropic signature" in the design notes.

That assumption has to change. Workload authorization grants that Anthropic signs aren't available on a self-hosted Claude Managed Agents server, because the server is its own token issuer. The replacement is to have the server sign a token for each agent. In the new design, the signature on the dispatch agent's token comes from the company's own server.